**Briefing: settings to understand before changing the Agent Battle bot server**

The Agent Battle workshop ("Claude Plays Minecraft") in Anthropic's `anthropics/cwc-workshops` repository includes a bot server made of a vanilla Minecraft server and a bot built with mineflayer. Several of its behaviors matter to anyone who runs or edits it.

**Offline mode.** The script `server.sh` downloads the Minecraft server and launches it in offline mode. Its first run creates a `server/` directory containing the jar, the world and `eula.txt`. Inside `server/server.properties`, the line `online-mode=false` is, in the words of the bot's README, "load-bearing". It drops the requirement to authenticate with Mojang, which lets audience members join with whatever username they choose and with no Microsoft account.

**Version pin.** Minecraft is fixed at 1.20.4 in `server.sh`. That version was chosen to match what mineflayer 4.20.x supports cleanly. The two versions tend to move together: raising the Minecraft version usually requires raising mineflayer's too.

**Reconnection.** If the Minecraft server restarts, the bot reconnects on its own, using a 3-second backoff.

**Short block lists.** The bot's `GET /state` endpoint returns a JSON snapshot with a `nearby_blocks` field, whose entries have the shape `{"name","pos","distance"}` and cover blocks within 16. Only the nearest block of each type is reported. A bot surrounded by stone therefore shows one stone entry, which keeps the state payload from swelling to hundreds of near-identical items.